`anthropic-beta: managed-agents-2026-04-01` is the beta header sent with List Deployment Runs (`GET /v1/deployment_runs`), the Managed Agents endpoint that lists the recorded runs of deployments. It is paired with the version header `anthropic-version: 2026-10-21`. The pair stays the same whether the request goes to the Claude API, to Claude Platform on AWS, or to Google Cloud (Anthropic managed). Those three differ in URL and authentication, but these two header lines are identical.

```bash
-H 'anthropic-version: 2026-10-21' \
-H 'anthropic-beta: managed-agents-2026-04-01'
```